A Slack Enterprise Grid widens who can reach Claude Tag under one condition. If no other Claude organization is paired on the Grid, people from unpaired workspaces can invoke Claude in a channel that is shared with your workspace. These people are still subject to access control: when an Owner sets a restriction on who can use Claude, on the **Advanced** tab of the **Slack** page, it covers them as well.